**Anthropic's use case form for Bedrock (Claude apps gateway)**

Anthropic's use case form is a one-time, account-level step that Claude apps gateway depends on when Amazon Bedrock is its model upstream. IAM policy gives the gateway permission to call Bedrock, and Bedrock turns on model access by default in commercial regions, which leaves this form as the remaining gate. If nobody in your AWS account has submitted it yet, open the Amazon Bedrock console, pick an Anthropic model in the Model catalog, and fill it in. Access follows immediately after you submit.